A pairing, in the `/claude-api latency-optimize` workflow, combines a paid latency lever with savings meant to offset its cost in a Claude application. It counts only when two conditions are met: the measured total cost per task stays within the cost limit, and quality holds. When either fails, the lever is described to the developer together with its price.